Once an answer has been verified, two chores remain: replying to the teammate and closing the ticket. One prompt in Claude Cowork can cover both, with a draft placed in Gmail or Slack and the decision posted, the source review linked, and the ticket marked done in Jira, Linear, or Asana. Messaging and task-tracker connectors make this possible. Claude requests approval before any send or change in Manual mode, except for a tool set to Always allow.